**What actually happens when I hit Sign in on the Claude Platform on AWS service page? I'd like to understand the handoff.**

Beforehand, you assume an IAM role with the `aws-external-anthropic:AssumeConsole` permission and select **Admin** or **Developer** on that AWS Console page. Clicking **Sign in** makes the AWS Console issue a JWT and redirect you to `platform.claude.com`, where the Claude Console lives. If this is your first sign-in, the platform provisions your Claude Console user just-in-time.

The resulting session is scoped to your Claude Platform on AWS organization. To confirm, look at the bottom-left of the Claude Console sidebar, which shows an **Account managed by AWS** indicator.